**Where `mcpServers`, `lspServers`, `userConfig`, and `channels` belong**

A Claude Code plugin distributed through a marketplace has two candidate places for these four fields: its entry in `marketplace.json` or a manifest inside the plugin. The choice depends on whether the plugin carries its own manifest. If it does, that file is the manifest Claude Code uses, so the four fields go there and stay out of the entry. The file in question is `.claude-plugin/plugin.json`.